A developer watching a long Claude Managed Agents task may need the shell back before the agent finishes. Stepping away from the terminal view of `ant beta:sessions connect`, a command in Anthropic's `ant` CLI, leaves the session working, and a later reconnection brings back the complete history, including whatever happened in between. The key for detaching is Ctrl+C; when nothing has been typed on the input line, Ctrl+D works as well.